A Python script that drafts podcast briefing notes asks Claude to search the web, then prints whatever returns, even when the work is unfinished. The Claude API runs web search in a server-side loop and might pause a long turn with the stop reason `pause_turn`. The script should test for it, then resend the user message, the paused content as an assistant message, and the same tools:

```python
client = anthropic.Anthropic()
user_msg = {"role": "user", "content": "Search for recent research on urban beekeeping"}
tools = [{"type": "web_search_20250305", "name": "web_search", "max_uses": 10}]

response = client.messages.create(
    model="claude-opus-5-6",
    max_tokens=4096,
    messages=[user_msg],
    tools=tools,
)

if response.stop_reason == "pause_turn":
    continuation = client.messages.create(
        model="claude-opus-5-6",
        max_tokens=4096,
        messages=[user_msg, {"role": "assistant", "content": response.content}],
        tools=tools,
    )
    print(continuation)
else:
    print(response)
```

This version handles one pause. A continued turn can pause again, so `continuation.stop_reason` also needs checking in a fuller script.